**What should I harden before shipping a streaming feature?**

Our script writes Claude API output to a file as it streams from the Python SDK. Every test run has completed cleanly. What failure case am I likely missing?

**Answer:** Interruption. If a stream is interrupted, your application may be left with incomplete content, so the file could hold only part of the reply. Two habits address this. First, handle partial responses: decide what your code does with an unfinished reply rather than treating whatever arrived as complete. The `message_stop` event, which fires once at the end, is the signal that the message is complete. Second, set timeouts that are appropriate for your application. Wrapping the `with client.messages.stream(...)` block in `try` and catching `anthropic.APIConnectionError` gives you a place to react to a lost connection and retry.